After a billing clerk at a surgical center posted patient details in a public Slack channel where Claude was active, the Owner wiped that channel's stored conversations and memory. She now fears the details could still turn up in Claude's answers in other channels.

The fear is reasonable. Claude Tag, the Claude app that works in Slack channels, can save workspace notes from a public channel. They inform replies in every channel, are stored with the workspace, and aren't deleted when a channel's scope is removed. When protected health information (PHI) was posted in a public channel where Claude is on, the Owner also does this:

1. On the **Channels** tab under **Claude's access**, open the workspace's page.
2. Choose **View memory files** from its **⋯** menu.
3. Delete any note that contains the information.

Deleting a note removes it from what Claude reads in every channel right away.